**Handover notes: finding out whether an inherited service runs in the default workspace**

I took over a Python service that calls the Claude API, and nobody knew which workspace its key used. A workspace is a division of a Claude Platform organization, and every organization has a default one. These are the steps I followed.

First I sent one message with the service's key in `ANTHROPIC_API_KEY`. This check uses a key scoped to a single workspace, not an Admin API key. In the Python SDK, `with_raw_response` exposes the headers:

```python
import anthropic

client = anthropic.Anthropic()

response = client.messages.with_raw_response.create(
    model="claude-opus-5-6",
    max_tokens=1024,
    messages=[{"role": "user", "content": "Hello, Claude"}],
)
workspace_id = response.headers.get("anthropic-workspace-id")
print(f"Workspace ID: {workspace_id}")
```

Next I switched credentials. Calling the Get Workspace endpoint with an Admin API key and the printed ID returned `"name": "Default"`, which is how the default workspace identifies itself.

That answer mattered because a colleague had put a monthly spend limit on the default workspace and assumed that it covered everything there. It might not count or stop three sorts of usage: work in the Claude Console such as playground, Claude Managed Agents sessions, and Claude Code or Claude Desktop usage from members who sign in with a Claude Console account and use the default workspace. The organization's spend limit does apply to all three, so I asked our admin to review that limit as well.